**History-editing 400: recovery takes a changed request and a harness fix**

The history-editing 400 ("The block is bound to a different conversation") stays in place for as long as the Claude API receives the same body. Recovery has two stages:

1. Change the request. Either strip the named thinking block and all later ones (all of them if the history has `role: "system"` messages or two same-role messages in a row) and retry once, or resend with `thinking.block_binding.prefix_mismatch_behavior: "drop_block"` under beta `thinking-binding-controls-2026-08-01`.
2. Fix the harness, the application code that builds each request, so it no longer edits history.